A former engineer named Wen is comfortable with the facts and holding of a Constitutional Law case. Asked whether the rule makes sense or what alternatives exist, she hedges. She wants to know which part of the reading to revisit.

The `cold-call-prep` skill in the Law Student plugin of Anthropic's claude-for-legal repository points to the dissent. Its post-drill summary has a "Before class tomorrow" section, and the template there carries a conditional line for students who were shaky on policy or theory questions: "read the dissent again — that's usually where policy questions come from." Shaky, in this summary, means questions where the student guessed or hedged. The link between dissents and policy questions is the skill's own claim, and it says "usually," not always.